# Review exercises: async tool results in the Claude Messages API

With async tools, a custom tool's call can get a running result (`status: "running"`) and then late results until a final result ends it. Each error below is a 400 `invalid_request_error`.

**1.** A crawl tool replies "Crawl has begun" with no `status`. Why is its next result rejected?

*Answer:* Omitting `status` makes a result final regardless of wording. The second result returns ``unexpected `tool_use_id` found in `tool_result` blocks`` and must be dropped. Multiple results require a running result first.

**2.** The same error appears after you removed the messages before a `compaction` block. What are your options?

*Answer:* The async call is gone from `messages`, as can also happen when trimming history. Reinsert the messages from your own copy, with the call and its results. Lacking a copy, drop all of that call's results.

**3.** A call's first running result and a second result sit together with no response from Claude between them, giving `each tool_use must have a single result`. What do you send?

*Answer:* If the second is final, send it alone in place of both. If it is also running, take it out and deliver its output after Claude's next response.

**4.** A call went from running to `"completed"`. How do you deliver one more log line?

*Answer:* Not through that call, which would return `was sent after the call ended`. Drop the result. Claude doesn't get dropped output, so return the line from a later call, for example to a status-reporting tool.

**5.** Your SDK helper always writes `is_error`, and you need `status`. What changes?

*Answer:* Assemble the `tool_result` block yourself without the helper, because the API rejects a block carrying both fields.